**Is this storm photo real?**

A local newsroom receives reader photos after every big storm, and a few have turned out to be machine-made. An editor asks the developer, Malik, to add a step that sends each submission to Claude Opus 5.6 with the question "Is this genuine?" and rejects anything it calls fake.

That step would not be dependable. Claude's vision, including on Claude Opus 5.6, has no way to determine whether an image was generated by AI. If asked, the model might give an incorrect answer, so it should not serve as a detector of synthetic or fake pictures.

Malik keeps the Claude API for work that image understanding supports, such as describing what a submission shows and reading visible street signs through an `image` content block in the Messages API. Editors establish authenticity by their own means.